**Do I have to pick exactly one coordination pattern for my whole multi-agent system?**

No. Anthropic's April 10, 2026 post "Multi-agent coordination patterns: Five approaches and when to use them" says that production systems often combine patterns. It covers five: generator-verifier (one agent produces output and another checks it), orchestrator-subagent (a coordinator dispatches bounded subtasks), agent teams (workers take parallel, independent, long-running subtasks), message bus (agents publish and subscribe to events) and shared state (agents read and write a common store). In the post's words, "These patterns are building blocks, not mutually exclusive choices," so one system can use different patterns for different parts of its work.